**Telling whether an MCP revision is ready to use**

An implementer looking at a revision of the Model Context Protocol (MCP) specification can judge its readiness and stability from its label. If the text is still being worked on and is not ready to be consumed, it is labeled Draft. If it is ready for use but can still pick up backwards compatible changes, it is the Current version. If it belongs to the past, is complete and will see no further changes, its label is Final.